# The Cohort Summary in the Legal Clinic Semester Handoff

Law school clinics replace their student workforce every semester. In the legal-clinic plugin of Anthropic's claude-for-legal repository, the `/semester-handoff` skill manages the departure by writing one handoff memo per active case. Once all of those memos exist, it produces a single cohort summary covering the whole group, saved at:

```
~/.claude/plugins/config/claude-for-legal/legal-clinic/handoffs/[semester]/_summary.md
```

The summary begins with four counts: departing students, incoming students, active cases transitioning, and cases closing at semester end with no transition. A Transitions table follows, one row per case:

```markdown
| Case | Outgoing | Incoming | Practice area | Urgency |
|---|---|---|---|---|
| [case_id] | [name] | [name or TBD] | [area] | [standard / deadline within 2 weeks / urgent] |
```

Two short sections come next. Unassigned collects every case whose incoming student is still "TBD", and the professor assigns those cases before the next semester. "Deadlines within 30 days of semester start" is drawn from the clinic's `deadlines.yaml` file and shows the cases that, in the template's words, "the new cohort hits running."

The last section, "Notes for professor," holds three kinds of observation. The first is any case that raised concern about student performance, flagged for closer supervision. The second is any case where the outgoing student is willing to stay on consult, such as a graduating 3L who wants to mentor the 2L taking over. The third is patterns across handoffs. The template's example reads: "three of six cases have active deadlines in first 14 days; consider front-loading ramp exercises on those practice areas." Ramp refers to `/ramp`, the plugin's skill for onboarding the new cohort.